**Q: Does `/claude-api latency-optimize` treat every open question the same way? Some it seems to shrug past, one it won't budge on.**

Money is handled differently from everything else. When the workflow, which shortens the wait on Claude API tasks, meets an ordinary open decision, it names a default and gets going. Reading your code, fetching documentation pages and profiling where the time goes never sit idle waiting for your reply.

A spend has one fixed default: "nothing billed". Silence on your side is never turned into consent for paid API calls. Timing runs need a yes from you, and a budget you name counts as that yes for runs inside the budget and for nothing beyond it.